**The `with ... events.stream(...)` block contains the history call (Python)**

`client.beta.sessions.events.stream(session.id)` delivers only those Claude Managed Agents events that occur after the stream opens. Earlier ones have to come from `client.beta.sessions.events.list`. The Python reference client for sessions with async tools places the list call on the first line inside the `with` block, so the stream is already open when the history is fetched. A comprehension keeps just the events whose `processed_at` is set.

```python
with client.beta.sessions.events.stream(session.id) as stream:
    history = [e for e in client.beta.sessions.events.list(session.id) if e.processed_at]
```